**Q: Training finished on my custom Claude model in Amazon Bedrock. I figured I could call it right away by the custom model name I picked. Is there another step?**

One step remains. According to the August 2024 Claude Cookbook tutorial on finetuning Claude 3 Haiku, a finetuned model must be hosted using Provisioned Throughput in Amazon Bedrock before you can use it. A completed finetuning job alone is not enough to send it requests.

Once the model is ready with Provisioned Throughput, you invoke it through the Bedrock API. The tutorial's Python code calls `invoke_model` on the `boto3` `bedrock-runtime` client and identifies the model by the Provisioned Throughput ARN, passed as `modelId`. It does not use the custom model name there.